A public company's deputy general counsel distrusts any legal summary that gives a rule without saying where it comes from. She needs to see the authority, and she needs to know whether it is still current.

When confirming state rules for written consents, the `/written-consent` skill in the corporate-legal plugin of Anthropic's claude-for-legal repository gives Claude three instructions. Claude is to cite the controlling statute section and any charter or bylaw provisions relied on. It is to verify currency, because state corporate codes are amended regularly. The third instruction reads: "Flag uncertainty for attorney verification rather than stating a rule you haven't confirmed." An unverified point about notice timing or signature form should therefore reach her marked as open. This matches the plugin's general position that every output is a draft for attorney review, not a legal conclusion.